**Is there some deadline by which an async tool call has to be closed? I have conversations from last week with calls still marked `running`.**

No deadline exists: the Claude API never requires an async tool call (a call you answered with a `running` result while the work continued) to end. Those old conversations only become a problem when you send one again. The call's latest result still reads `running`, so Claude might wait for a result that will never arrive.

This typically happens after a user cancels or your process shuts down. If you can still get the call's real outcome, send that. If you can't, end the call with a `failed` result.